`inbox-searcher` is the one subagent listed as available in the `CLAUDE.MD` file of Anthropic's email-agent demo (`email-agent/agent/CLAUDE.MD` in the GitHub repository anthropics/claude-agent-sdk-demos). A subagent here is a specialized helper that the demo's agent selects for an email task. The file states the purpose of `inbox-searcher` as "Email search specialist for finding relevant emails through iterative searching". No other subagent appears under the file's "Available Subagents" heading.